Runners using a marathon-coaching app tell its agent on Tuesday that they prefer morning workouts and distances in kilometers. By Thursday, in a fresh Claude Managed Agents session, the agent offers an evening run measured in miles. The developer's stopgap is to paste a hand-written summary at the start of each run.

The forgetting is the default behavior: a session can't see what the agent learned in earlier ones. A memory store (public beta) closes that gap. It is a workspace-scoped collection of small text documents that persists across sessions, which suits per-user preferences and project context. In Python, the developer creates one like this:

```python
store = client.beta.memory_stores.create(
    name="Runner Preferences",
    description="Per-runner workout times, units and race goals.",
)
```

Listing the store in a new session's `resources[]` lets the agent read and write those notes. Credentials, API keys and tokens must never go into it.